**Deterministic stripping for user-turn images**

Deterministic stripping means that a client-side image cap chooses what to remove purely as a function of the append-only history. It is meant for cases where capping user-turn images on the Claude API is unavoidable. When the cap is crossed, the client strips down to the cap minus a headroom, so that a crossing occurs once every N images instead of on each request. On models with preserved thinking, such as Opus 5.5+ and Claude Haiku 5.5, this lowers only the frequency of breaks. Every crossing edits history and costs the reasoning after it.